An IT administrator, Hal, plans to change the organization ID that his company sets for Claude Desktop, which it deploys with its own model provider and the GitHub connector. An analyst asks what will happen to the repository files in her Cowork project, which she added through **GitHub** on the project's page.

The copies come along. The same is true when a user exports their work. In the new place, though, they are ordinary files, and Claude Desktop doesn't ask GitHub about them.

To get newer versions there, the analyst adds the repository to the project again. The new versions arrive beside the earlier copies, so the project then holds both sets.